Moving rows from a spreadsheet into a freshly built tracker doesn't have to mean typing them in one at a time. You can attach the file to your conversation with Claude and write something like "Load these forty rows into the tracker," and Claude adds them as saved entries. The tracker in this case is a custom artifact, the kind of interactive page Claude builds to order, set up to keep what people enter (a feature of paid plans).